**Briefing: approvals, evidence and metrics around intent.md**

**Subject.** Anthropic's AI-native SDLC playbook (Louis Claxton, August 21, 2026) begins the development process with `intent.md`, a markdown proto-spec, and follows it with `spec.md`, a requirements and design spec. This briefing covers who approves these files and how the first play is measured.

**Review of intent.** The trigger for an `intent.md` may be a person's idea, a filed ticket, or an incident surfaced via an alert. The playbook applies the same steps whether the intent originates from an event trigger or an agent: before the commit, the product owner reviews the agent-written file and corrects it.

**Evidence.** For the Plan stage, the governance evidence is the committed `intent.md` itself. Its author, timestamp and full revision history are logged in the git history of the intent home, the shared version-controlled location for these files. When the product owner accepts or rejects an intent for Stage 2: Design, that decision is recorded as the merge or the closing review.

**Approval to build.** Progress from Design to Build is always a human teammate's decision. The product owner decides, bringing in a technical lead where the organization classes the work as higher risk. Acceptance of the spec starts the plan mode play in Stage 3: Build.

**Metrics for the intent play.**
- The leading indicator is elapsed time from the first conversation to a committed `intent.md`, taken from git history. The playbook's expectation is a drop from a multi-week elicitation and refinement cycle to hours.
- The first lagging indicator is the survival rate, which is the share of `intent.md` files accepted into Design rather than closed.
- The second lagging indicator is the number of changes to an `intent.md` made after the first `spec.md` commit for the same change.